After dialing down spend on a spreadsheet assistant built with Claude Opus 4.8, a developer sees a change. Asked to fix one formula, the assistant fixes exactly that formula and does nothing about the neighboring cells. On a trickier reconciliation request, the reasoning looks thin.

Both observations trace to the effort parameter, the setting that trades intelligence against token spend. Claude Opus 4.8 respects effort levels strictly, most of all at the low end. At `low` and `medium`, it scopes its work to what was asked and doesn't go beyond the request. That restraint is good for latency and cost, and it explains the single fixed formula.

The thin reconciliation shows the risk on the other side: moderately complex tasks at `low` effort may be under-thought. The developer can keep `low` for short, scoped edits and raise effort for the requests that need more reasoning.